**Linked organizations: accept the Platform Zero Data Retention terms in each one?**

*Several orgs, all linked in the Verification Portal. One acceptance or many?*

One. Accept the Platform Zero Data Retention terms a single time, and do it from a linked organization that is on the Claude API. The acceptance then extends to each linked organization that meets two conditions: it isn't HIPAA-ready, and it's set to **Customer use**. A linked organization that is HIPAA-ready, or that lacks that setting, falls outside the acceptance. If any of your linked organizations lives on a cloud platform, ask your Anthropic account team to check its **Customer use** setting for you.